**Two skills in one request, say Word and Excel. What does the JSON look like?**

Put one entry per skill in the `skills` list of the Claude Messages API `container` parameter. That list determines which Agent Skills (packaged instructions and files Claude loads when relevant) are available inside the execution container. An Anthropic pre-built skill is described by three fields: `type` set to `"anthropic"`, the `skill_id`, and `version` set to `"latest"`. In Python:

```python
container={"skills": [
    {"type": "anthropic", "skill_id": "docx", "version": "latest"},
    {"type": "anthropic", "skill_id": "xlsx", "version": "latest"},
]}
```

Send `container` on every request that uses skills, since it is required each time, and pair it with `tools=[{"type": "code_execution_20260521", "name": "code_execution"}]`, because the skills execute through code execution.